**Q: I keep mixing up `CMA_SANDBOX_MAX_IDLE` and `CMA_SANDBOX_WORKSPACE_KEEP`. Which one keeps files for a month?**

`CMA_SANDBOX_WORKSPACE_KEEP` does. Both variables go in `.env` for self-hosted Claude Managed Agents on Docker Compose, and they govern different things.

`CMA_SANDBOX_WORKSPACE_KEEP` is about storage: how long an idle session holds on to its `/workspace` volume. It takes days or hours, such as `30d` or `12h`.

```
CMA_SANDBOX_WORKSPACE_KEEP=30d
```

`CMA_SANDBOX_MAX_IDLE` is about the running sandbox: how long it stays up after a turn, 1 minute by default. A stopped sandbox doesn't take the files with it, since the next sandbox finds them on the session's volume. Neither variable changes the limit that stops a sandbox after about 1 hour.